**Q: I passed `--limit` to `ant beta:agents list` expecting a single result and still got a long list. Am I stuck with `| head -1`?**

No, the flag you want is `--max-items N`. In the Anthropic CLI (`ant`), list endpoints auto-paginate and `--limit` only sets the server page size, so it doesn't cap what you receive in total. `--max-items N` bounds the result set itself, with no need to pipe through `head`.

This captures the ID of the first agent in Claude Managed Agents (beta) in a shell variable:

```sh
FIRST=$(ant beta:agents list --transform id -r --max-items 1)
```

`--transform id -r` reduces each result to a bare ID on its own line, and `--max-items 1` stops after one result, so `$FIRST` holds a single agent ID.